After turning on automatic removal of old tool output, the maker of a coding agent worries about paying to rewrite the prompt cache just to free a few hundred tokens.

The concern is valid: on the Claude API, tool result clearing (`clear_tool_uses_20250919`) invalidates cached prompt prefixes when it clears content, and each clearing incurs cache write costs. This strategy is part of context editing, in beta under the `context-management-2025-06-27` header. Its `clear_at_least` option, unset by default, demands a minimum number of cleared tokens per activation. If the API cannot clear that amount, it does not apply the strategy.

He adds the option to his edit in `context_management.edits` (Python):

```python
edit = {
    "type": "clear_tool_uses_20250919",
    "trigger": {"type": "input_tokens", "value": 30000},
    "clear_at_least": {"type": "input_tokens", "value": 5000},
}
```

Now clearing proceeds only when 5,000 tokens or more can go, which helps make breaking the cache worthwhile. Later requests can reuse the newly cached prefix.